# Bash or Monitor? A decision guide for the TypeScript Agent SDK

Two built-in Claude Code tools can run a shell command in a TypeScript Agent SDK session. They differ in how results reach Claude and in how long they may run.

**A command that should simply run fits `Bash`.** It executes Bash commands, with an optional timeout and optional background execution. `BashInput` needs `command` and may add `timeout` (in milliseconds), `description`, `run_in_background` and `dangerouslyDisableSandbox`.

**A stream of events that Claude should react to fits `Monitor`.** It runs a background source and hands each event to Claude, which removes the need to poll. With `command`, each stdout line of the script is one event. With `ws`, each text frame on a WebSocket is one event, which requires Claude Code v2.1.195 or later. A call supplies exactly one of the two.

| Case | Field | When omitted | Upper limit |
| --- | --- | --- | --- |
| `Bash` with `run_in_background`, Claude Code v2.1.285 or later | `timeout` | 1800000 ms | 7200000 ms unless raised |
| `Monitor` | `timeout_ms` | 300000 ms | 1800000 ms effective |

A foreground `Bash` command has a default ceiling of 600000 ms, and a larger `timeout` is clamped to it.

Monitor accepts `timeout_ms` values up to 3600000, but any accepted value above 1800000 is cut down to that 30-minute deadline. Once the deadline arrives, the watch stops and Claude gets a single notice, so it can open another watch if one is still needed.

Permissions do not separate the two for shell commands. A `command` run through Monitor is subject to the same permission rules as Bash.